**Keeping the Mantle token out of static storage**

Some deployments cannot have the Amazon Bedrock Mantle bearer token stored as a static value. For that case, Claude Desktop on 3P, the third-party inference setup of Claude Desktop, can obtain the token at runtime from an executable that writes it to stdout. Such an executable is called a credential helper, and the configuration key for it is `inferenceCredentialHelper`. It is the alternative to distributing a long-lived token as `inferenceBedrockBearerToken`.